# Troubleshooting Claude Tag: Claude is missing or silent in a channel that matches an auto-join pattern

**Symptom.** A new public Slack channel has a name that matches a row in Claude Tag's **Auto-join channels** table, yet Claude didn't join, or it joined and doesn't answer.

**Cause 1: Claude is switched off for that channel.** Auto-join patterns never turn Claude on. A new channel takes its workspace's **Enable Claude Tag** setting, or the **Slack** page's when the workspace has none, and Claude doesn't join while that switch is off. To get replies in this channel only, invite Claude and turn on the channel's own **Enable Claude Tag in this channel** switch.

**Cause 2: a blocked pattern also matches.** An entry in **Blocked channel patterns** overrides an auto-join pattern for the same channel. Check the **Slack** page as well as the workspace's page, because workspaces inherit the organization's patterns and can't remove them.

**Cause 3: the channel includes a Slack guest.** Claude is disabled in such channels by default. The setting **How should Claude work in channels with guests** starts at **Restrict**, under which Claude doesn't reply, and a mention gets a short notice with a link to the setting. The same setting decides whether Claude answers in Slack Connect channels (shared with another company), where **Restrict** posts no notice at all.

Find it in the **Access** group on the **Advanced** tab of the **Slack** page, a workspace's page or the channel's page, under **Claude's access > Channels**. A channel that shows **Inherit** uses the value from its workspace or the **Slack** page. Change the value on the channel's own page to open only that channel, since a workspace's value applies to every guest channel it covers.